Customer-owned storage, customer-managed encryption keys, and the use of models that normally require data retention without the data being retained are features of Enterprise Frontier Safeguards. The Claude platform's User Profiles API names them `storage`, `cmek` and `data_retention_exemption`. A key is present for each feature the calling organization may read, whether or not it has been approved, and an absent key is no sign of an inactive feature. Unfamiliar keys should be ignored, because Anthropic may add more features. All of these keys appear in the `features` map of the `UserProfileEfsProgram` object.